A Zoom meeting's passcode appears in the invite details and is also available through the Meetings API. For an Android app using Zoom's Meeting SDK, the passcode is only conditionally required rather than always needed. The Android Meeting SDK reference in the Zoom plugin for Claude, a partner-built plugin in the anthropics/knowledge-work-plugins repository, stores this value in the environment variable `ZOOM_MEETING_PASSWORD`.